After adding Ruby error checking to Claude Code, Fatima opens her process list and finds no `ruby-lsp` running. So far she has only asked Claude questions and had it update a Markdown file, and she suspects the install failed.

It may be fine. The language server behind a Claude Code code intelligence plugin starts the first time Claude edits a file with one of the plugin's extensions. Installing the `ruby-lsp` plugin isn't the trigger, and an edit to a file type the plugin doesn't handle isn't either.

To get it going, Fatima has Claude edit a Ruby file in her terminal session. A useful test is asking Claude to introduce a type error and then fix it; a line such as `Found N new diagnostic issues in M files (ctrl+o to expand)` under the faulty edit shows that the server started.